In the merchant portal of ACME Mobile, the telecom demo in anthropics/commerce-agents, a change that the merchant agent has staged is applied, under the default configuration, when someone presses the button on its preview card. Anyone who wants an approval typed in the chat to be enough for applying the change can switch that behavior on by setting `MERCHANT_REQUIRE_HOST_APPROVAL=0`.